A fundraiser has long wanted first-time givers to hear from her charity at set points through the year, but she never finds a free day to build the sequence. Jay Martin, Marketing and Communications Manager at Montgomery County Food Bank, handed a job like this to Claude Cowork. He left a session running one evening and returned to a finished workflow. In it, a first gift triggers four contacts: a thank-you, a one-week survey, a three-month invitation to give monthly and a one-year anniversary note. Martin estimated that building the workflow by hand would have taken about a day. "Claude lowers the barrier between a good idea and not enough time," he said in the food bank's Claude customer case study.